The Get User Profile endpoint of the Claude API can be called with curl at `https://api.anthropic.com/v1/user_profiles/` followed by the profile ID. A user profile is a record of an entity that a platform serves through the API. In the command below, `$USER_PROFILE_ID` holds the `uprof_...` ID, the `anthropic-version` header is `2026-10-21`, and the API key is sent as a bearer token.

```bash
curl https://api.anthropic.com/v1/user_profiles/$USER_PROFILE_ID \
    -H 'anthropic-version: 2026-10-21' \
    -H "Authorization: Bearer $ANTHROPIC_API_KEY"
```